**Controlling which MCP servers Claude Code users can add**

Per-server control over MCP in Claude Code comes from the `allowedMcpServers` allowlist. Blocking CLI flags alone is not enough, because servers added through `claude mcp add` or through a `.mcp.json` file remain possible after the `--mcp-config` flag has been shut off. An administrator who shuts that flag off with the managed `disableSideloadFlags` setting (Claude Code v2.1.193 or later) therefore sets the allowlist alongside it.